Listing transactions, recurring charges and spending categories corresponds to three tool names in a Claude plugin for personal finances: `transactions__list_transactions`, `transactions__list_recurring_charges` and `transactions__list_spending_categories`. Managing automation rules and tags corresponds to two more, `transactions__manage_automation_rules` and `transactions__manage_transaction_tags`. The plugin that provides these five transaction tools is Era Context, found in the Claude marketplace.